Between five and seven trillion dollars in annual insurance premiums are touched by the platforms of one company, by the account in Anthropic's customer case study. Billions of policies run on those platforms, operated by 1,100 customers ranging from carriers to brokers to third-party administrators. The company that supplies these core systems to the global insurance industry is DXC Technology.